Coordinators of an amateur astronomy club upload observation logs for an agent to summarize, and sometimes they pick the wrong log. The club's developer added a "remove" button, but it only hides the row in the club's own database while the upload stays on Claude Platform.

The Files API used with Claude Managed Agents has a delete operation, and what it takes is the file's ID. In the TypeScript SDK's beta namespace:

```ts
await client.beta.files.delete(id);
```

A client that speaks plain HTTP sends a `DELETE` request to the file's own path:

```
DELETE /v1/files/{id}
```

Both forms are the same operation. The button handler therefore needs the Files API ID of the mistaken log. If the app has lost track of it, `client.beta.files.list` without a `scope_id` filter returns all files uploaded to the account.